**A wedding planner trials every model family**

Couples chat with a wedding-planning assistant for months, so old messages need condensing without making anyone wait. The team wants to compare many Claude models before settling on one and asks where the selection is widest.

Background compaction fits the need: a summary request runs while the chat continues, and the resulting block replaces the messages it covered. It is in beta on the Messages API and requires the `compact-2026-09-04` header. The Claude API lists 18 models for it, more than any other platform:

- Claude Fable 5.2, 5.1 and 5
- Claude Mythos 5.2, 5.1, 5 and Claude Mythos Preview
- Claude Opus 5.6, 5.5, 5, 4.8, 4.7 and 4.6
- Claude Sonnet 5.6, 5.5, 5 and 4.6
- Claude Haiku 5.5

Cloud platforms list fewer models, so a winner picked here should be checked again before the assistant moves elsewhere.